`coworkSessionRetentionDays` is a Claude Desktop setting that Anthropic advises admins to set if they already set `chatSessionRetentionDays`. The advice appears in the Claude changelog entry announcing that unified Claude, which combines chat and Claude Cowork in one message box, is on by default in current versions of Claude Desktop through Amazon Bedrock, Google Cloud, and Microsoft Foundry.